A translation agency has dropped a terminology tool, and a developer wants its plugin gone from Claude in Slack. Earlier attempts to add things were refused, so he assumes that removal is blocked too.

That depends on the restriction. In the Claude Tag API (beta, Claude Enterprise organizations only), plugins live in a Claude Tag Bundle, a set of instructions and access attached to Slack channels or workspaces. A request that only removes is allowed when the first restriction that describes the organization is one of these:

- It is approved for a customer-managed encryption key (CMEK), or Anthropic cannot rule out such a key.
- It stores its data outside the US.
- It is not enabled to run Claude's sessions in the cloud.

He can send `plugin_ids` without the unwanted ID. He should confirm the decision first, because the organization might be unable to add the plugin back.